**`tools` stays fixed for the life of a conversation**

The `tools` parameter should be left as first built when a conversation runs on a Claude model with preserved thinking, such as Claude Sonnet 5.5. Code that adds, removes, or rewords a tool there, or that gains tools when an MCP server connects, alters the content the prefix check compares for thinking blocks already produced. The fix is to stop changing `tools` and to add or remove tools in a system message, which is a `role: "system"` entry in `messages`.